**forecast_scope.md on what a forecast typically rests on**

The `forecast_scope.md` prompt in Anthropic's Clinical Trial Forecast skill names five questions that typically underlie the parameters of a trial success model:

1. The control-arm response under this design and population.
2. How much of the earlier-phase effect will carry into this trial, judged from precedent pairs in the class and indication.
3. The trial's design, analysis and powering.
4. Safety, tolerability and operational risks that could end it.
5. The bar for success, both regulatory and clinical.

Claude is told to adapt these to the trial at hand.